A cinema chain runs a ticket kiosk in C# and a staff portal in PHP. Both create agents, and both switch off URL fetching through one general-purpose settings class that dates from an older SDK.

That construction has to be updated. In the Go, Java, C# and PHP SDKs for Claude Managed Agents, `configs` on `agent_toolset_20260401` is a union with one member per built-in tool, and each entry is built from its own tool's type. Code written when all tools shared a single config type must change how it constructs entries. Disabling `web_fetch` in C#:

```csharp
new BetaManagedAgentsWebFetchToolConfigParams { Enabled = false }
```

And in PHP:

```php
BetaManagedAgentsWebFetchToolConfigParams::with(enabled: false)
```

The other seven tools have matching types, for example `BetaManagedAgentsBashToolConfigParams`. Python, TypeScript and Ruby entries written with only `name`, `enabled` and `permission_policy` need no such update.